The facilities group asks Omar, an Owner of a university department's Claude Enterprise organization, to let Claude update maintenance records in their tracker. He approved their request to search the tracker within minutes last month and is about to do the same here.

This request deserves a different level of sign-off. A connector links Claude to another application, and write access on it means Claude, acting as the member, can change or overwrite information in that application. Read access only lets Claude see it. The suggested practice is to have the organization's named data-risk owner approve write grants, so that the risk is managed by the person who owns it. Omar should pass the facilities request to that person, and change the tracker connector to read-write for the group once the approval comes back.